**Accepted values of `effort` in Managed Agents**

The `effort` field of the `model` object on a Claude Managed Agents agent has two accepted shapes. One is a level string: `low`, `medium`, `high`, `xhigh` or `max`. The other is an object that carries the level under `type`. Both of these request high effort on Claude Opus 5.6:

```json
{"id": "claude-opus-5-6", "effort": "high"}
```

```json
{"id": "claude-opus-5-6", "effort": {"type": "high"}}
```